An upload alone does not put a file in front of the agent; the file also has to be mounted in the session's sandbox. At session creation in Claude Managed Agents (beta), that is done by listing it in `resources`. The Python call below mounts `file`, the object returned by an earlier Files API upload, alongside the agent and environment IDs:

```python
session = client.beta.sessions.create(
    agent=agent.id,
    environment_id=environment.id,
    resources=[
        {"type": "file", "file_id": file.id, "mount_path": "/data.csv"},
    ],
)
```

Amazon Bedrock supplies session files without the Files API.